**The Earnings Update Report in the earnings-analysis Skill**

Anthropic's GitHub repository anthropics/financial-services contains an agent plugin called earnings-reviewer, and one of that plugin's skills is named earnings-analysis. The skill instructs Claude in writing an earnings update: a professional equity research report that analyzes a company's quarterly results. It applies only to companies already under coverage, and it follows institutional standards, which it describes as JPMorgan, Goldman Sachs and Morgan Stanley format.

The physical shape of the report is fixed in advance. An update runs 8-12 pages and 3,000-5,000 words. It carries 8-12 charts but only 1-3 summary tables. The font is Times New Roman throughout, unless the user specifies another.

Timing and audience determine the content. The skill calls this a fast-turnaround format, with a turnaround of 1-2 days and publication within 24-48 hours of the earnings release. Readers are clients who already know the company, so the report does not rehash company background extensively. It concentrates on what is new: the beat or miss, key metrics, updated estimates and the impact on the investment thesis.

Of these new items, the beat or miss comes first. A company beats when its results come in above estimates and misses when they fall below. Claude is told to lead with that outcome and to put a number on each variance. The illustrative wording in the skill is "Revenue beat by $120M or 3%". A quantified variance is not enough by itself, because the report must also explain why results differed from expectations.